Keeping related conversations together, along with reference files and custom instructions, calls for a workspace in Claude that persists. That workspace is a project. Once files are uploaded to it, Claude can search them to produce accurate responses grounded in their contents, and this search over project files is known as RAG for projects, where RAG stands for retrieval-augmented generation.